**Risky actions that Claude Code checks without prompting for everything**

A force push over someone else's work, a deploy or migration in production, a `curl | bash` command, and sensitive data leaving for an external endpoint are all actions a person would normally want to halt. So is a step that seems to originate from content Claude read instead of from your own instructions. In Claude Code, these are the cases on which the classifier model behind auto mode concentrates. It is a model making judgment calls and can err, so "never" rules belong in deny rules or hooks.